**Separating session-only and on-disk cron jobs (TypeScript Agent SDK)**

A listing of scheduled jobs in the Claude TypeScript Agent SDK mixes two kinds: durable ones from `.claude/scheduled_tasks.json` and session-only ones from the current session. To split them, test for `durable === false`, which marks session-only jobs. Filtering on `durable === true` misses the jobs loaded from disk, since they leave the field out. All entries include `id`, `cron`, `humanSchedule` and `prompt`, while `recurring` and `nextFireAt` are optional. The tool that returns this `jobs` array is `CronList`.

```typescript
function split(output: { jobs: { id: string; durable?: boolean }[] }) {
  return {
    sessionOnly: output.jobs.filter((job) => job.durable === false),
    fromDisk: output.jobs.filter((job) => job.durable === undefined),
  };
}
```